**Q: Every new thread in my Claude Code project is a separate session. Do I need to re-explain the background each time?**

No. Claude Code Projects (public beta on Pro, Max, Ultra, Team, and Enterprise plans) carries standing context across threads, the parallel sessions Claude starts for each task. Three things hold it, and you set each one once:

- **Project memory:** notes Claude keeps about the project, such as requirements, decisions, and pitfalls.
- **Project instructions:** text sent to each new thread and to Claude in the project conversation.
- **Repositories, files, and environment:** what cloud threads clone, read, and run in.

A thread running on your own computer through Remote Control differs: it starts with the project's instructions but without its memory files loaded, and it uses that machine's files and tools instead of the cloud environment.